**Briefing: the auth types that Claude's MCP client accepts**

The `build-mcp-server` skill, part of the mcp-server-dev plugin in Anthropic's claude-plugins-official GitHub repository, includes a reference on authentication. It observes that auth is why most people end up needing a remote MCP server even when a local one would be simpler: OAuth redirects, token storage and refresh all work cleanly when a real hosted endpoint exists to redirect back to.

Following the MCP spec is not enough on its own, because Claude's MCP client supports a specific set of auth types:

| Type | Notes |
|---|---|
| `oauth_dcr` | Dynamic Client Registration (DCR) is supported. |
| `oauth_cimd` | Client ID Metadata Document (CIMD) is supported and recommended over DCR for directory entries. |
| `oauth_anthropic_creds` | A partner gives Anthropic its `client_id` and `client_secret`, and access is gated by user consent. |
| `custom_connection` | The user supplies the URL and credentials at connect time, Snowflake-style. |
| `none` | The server is authless. |

For `oauth_anthropic_creds` and `custom_connection`, the contact is `mcp-review@anthropic.com`. High-volume directory entries should prefer CIMD or Anthropic-held credentials, since DCR registers a new client on every fresh connection.

Two approaches are not supported: bearer tokens pasted by the user (`static_bearer`), and a pure machine-to-machine `client_credentials` grant without user consent.

One callback URL serves all surfaces: `https://claude.ai/api/mcp/auth_callback`. The full reference is at https://claude.com/docs/connectors/building/authentication.